A technical writer, Henrik, needs a script that goes through his team's guides, corrects outdated terms, and creates a new summary file. He wants it to finish unattended.

In Claude Code's non-interactive mode, `claude -p`, the `--allowedTools` flag lists tools that Claude can use without a permission prompt. Naming `Read`, `Edit`, and `Write` lets Claude read, edit, and create files without asking:

```bash
claude -p "Correct outdated terms in the guides and create a summary file" \
  --allowedTools "Read,Edit,Write"
```

The permission has exceptions. These include writes to protected paths and reads from network paths, which listing the three tools does not approve. That matters to Henrik if some guides live on a network path, because those reads fall outside what the flag allows without asking.